The first design sketch at a brewery group had a loop in it: every second, ask Anthropic whether any employee prompts are waiting for approval. The developer wanted each prompt in the Claude Enterprise organization checked against a house rule before Claude answered.

That loop points the wrong way. With Inference hooks, Anthropic is the caller. When a user submits a prompt on a governed surface, Anthropic sends an HTTPS `POST` carrying the conversation transcript to the organization's AI security server (a service run by the company or its security vendor) and waits, before inference runs, for an `allow` or `deny` verdict.

So the developer builds an endpoint that receives requests. It must answer within the verdict timeout that the organization configures, 5 seconds by default. Once the organization generates its signing secret, requests are signed according to the Standard Webhooks specification, so the server can verify the sender.